**We just launched Claude Enterprise. How do I tell whether people are really using it?**

Start with your analytics, which live in three places: the dashboard, Analytics chat, and the Analytics API. All three report what members actually do with Claude. The numbers mean little alone, so read them against your rollout objective, the statement of what success looks like for your deployment. The pattern to look for is whether adoption is spreading across the organization or stalling in a few groups. For example, an organization might find four weeks in that most groups are active and climbing while one sits flat at about ten percent of its members active. That flat group is where the admin starts asking questions.